Tomás builds internal tools for a language school. His app starts without any error, yet when something happens in Zoom, none of the code he wrote to react to it ever runs.

His app uses Zoom Rivet, and the "Rivet Common Issues" guide in the partner-built Zoom plugin of Anthropic's knowledge-work-plugins repository describes this symptom exactly: `client.start()` succeeds, but no event callbacks fire. The guide files it under webhooks never reaching handlers, meaning the event notifications are not arriving at his callbacks even though startup went fine.

Two of the guide's checks concern the endpoint URL entered in the Marketplace. First, that URL must point to the correct module port. Second, the endpoint must include the `/zoom/events` suffix. Tomás should open his Marketplace settings, compare the port the URL reaches with the one his module uses, and confirm the address ends in `/zoom/events`.